Two versions of a prompt compete inside a patent-licensing startup, each with a champion, and the team picks between them by argument. Both have Claude summarize license agreements through the Claude API.

Prompts often need testing and optimization before they are production ready. The way to decide is an empirical evaluation built on defined success criteria, combining quantitative and qualitative methods systematically. Five metrics are candidates:

- **ROUGE scores** measure overlap with an expert-created reference summary, focusing primarily on recall.
- **BLEU scores** measure the precision of n-gram matches against reference summaries.
- **Contextual embedding similarity** compares vector representations of the generated and reference summaries.
- **LLM-based grading** has an LLM such as Claude score summaries against a rubric.
- **Human evaluation** has legal experts judge quality, which is expensive and time-consuming at scale.

Running both prompts through the same evaluation gives the team evidence for choosing and refining one.